Versioning is the reason Claude Managed Agents (beta) separates the agent, a persisted config, from the session, a run that references it. Since sessions pin to a version when created, a developer can tweak the prompt or add a tool without breaking sessions already in progress. The same mechanism supports rolling back a change that regresses and A/B testing versions side by side. Calling `agents.create()` fresh on every run forfeits all three benefits.